**Q: My Claude Code mod is supposed to recolor the Code tab in the Desktop app, but nothing happens. Where do I start?**

Rule out one exception first. If you use a third-party provider instead of a Claude account in Claude Desktop v5.11492.5 or earlier, the Code tab keeps its own colors, and the checks below don't apply.

Otherwise, missing or vanishing mod colors have four causes to check:

1. **Old version**: colors need Claude Code v2.1.324 or later in the Code tab, so update the Desktop app.
2. **Mod not loaded**: for a mod you wrote, check its files and their paths.
3. **Refused theme**: have Claude run the mod's call to `makeColors`, the function that builds the theme from hex colors.
4. **Another `$.theme` call**: any mod calling `$.theme.set` or `$.theme.clear()` removes colors set earlier.